A data analyst's plugin includes a tool that does its job in Claude Code, but when she asks for the same thing in a claude.ai chat, the tool isn't available.

What she has is a bundled local connector. A local connector in a Claude plugin runs a program on a machine, such as her computer or one in the cloud, rather than reaching a service over the internet. It works in Claude Code and in a Cowork session that runs on her computer in the Claude desktop app. It doesn't work in chat.

She can confirm this by opening the plugin's page, where a local connector is marked **Runs in each session** or listed apart from the plugin's other connectors. For this task she switches to Claude Code or to a Cowork session on her computer.